Oskar hands files to two colleagues: one manages policies with Group Policy and the other works in a profile editor. He exported Claude Desktop's settings list, got a single zip with a name neither had asked for, and wonders whether something is missing.

The file name depends on the **Format** checkboxes in **Developer → Export Configuration Template…**, the window that exports a value-free list of manageable settings:

- **Group Policy template (ADMX)** saves `Claude-ADMX.zip`, which holds `Claude.admx` and `en-US/Claude.adml`.
- **Profile Manifest (.plist)** saves `com.anthropic.claudefordesktop.plist`.
- Both selected saves `Claude-Configuration-Templates.zip`, which holds all three files.

Since every checkbox starts out selected, Oskar received `Claude-Configuration-Templates.zip`. Unzipping it gives him the two ADMX template files for one colleague and the Profile Manifest for the other.